Halfway through designing a plugin, a busy sales director tires of the questions and types, "whatever you think is best." He hopes Claude will simply take it from there.

The create-cowork-plugin skill in Anthropic's knowledge-work-plugins repository covers this reply. In Phase 3, Design & Clarifying Questions, Claude is told to respond with specific recommendations and to get explicit confirmation from the user, so the director still approves the choices. The goal of the phase is to specify each component in detail and resolve all ambiguities before implementation starts. Claude asks targeted design questions for every component type in the plan, groups them by type, and waits for answers before proceeding. What comes out is a detailed specification for every component.